To make the user `user_01WxYzAbCdEfGhJkMnPqRsTu` an admin of a Workspace from the command line, set `WORKSPACE_ID` and `ANTHROPIC_API_KEY` in the shell and run:

```bash
curl https://api.anthropic.com/v1/organizations/workspaces/$WORKSPACE_ID/members -H 'Content-Type: application/json' -H 'anthropic-version: 2026-10-21' -H "Authorization: Bearer $ANTHROPIC_API_KEY" -d '{"user_id": "user_01WxYzAbCdEfGhJkMnPqRsTu", "workspace_role": "workspace_admin"}'
```

Authentication here is the key placed after the word `Bearer` in the `Authorization` header. The command sends a JSON body to the Claude API's beta Create Workspace Member endpoint.